**From public release to running container: the path of an MCP tunnel stack image on a Compose host**

Consider a Linux host that runs the Claude Enterprise MCP tunnel stack with Docker Compose and pulls from its operator's own registry. An image passes through three stages on the way there, and their order is fixed.

The first stage happens at the public addresses, where the release is verified. Nothing has been copied yet at this point.

The second stage is the copy. The release is copied by digest, and the tool must be one that keeps the digest intact, such as `crane copy`.

In the third stage the deployment learns where the copies are. Under Compose this takes two variables in the `.env` file: `PROXY_IMAGE` and `TUNNEL_CLIENT_IMAGE`.

The copying isn't a one-time task. Each upgrade brings new images, and they need to be in the private registry before the upgrade starts.

A deployment behind a forward proxy may have an extra stage, in which the operator builds images that include the forward proxy's certificate authority (CA) and pins their digests. Those pins survive an upgrade unchanged. To avoid carrying digests from the earlier build into the new release, the operator builds on the new release ahead of the upgrade and pins the resulting digests. The work is limited to the five steps that add the forward proxy's CA to the images, with digest pinning among them, and nothing beyond those five steps is repeated.

An operator with both a private registry and forward proxy images therefore has two preparations before every upgrade: copying the new images, and rebuilding and pinning on the new release.